**Our Owner and I disagree about what Ready proves**

*Our claude.ai Owner says the MCP tunnel page reads Ready, so the cluster side must be good. But adding the connector in Claude Enterprise fails. Should I skip checking my side?*

Don't skip it. **Ready** on the tunnel's page doesn't tell you whether the tunnel client is connected, so you have to verify that connection on its own. It is the first check on the request's path when adding a connector fails or when no tools show up.

If the tunnel client turns out never to connect, run its `doctor` command and fix whichever check fails. If it is connected, move on in order: the tunnel's organization, its certificate, the connector URL's subdomain, and finally the URL's path.